The baseline run of a measured latency search does more than measure noise. A measured latency search compares many speed changes to a Claude workload on an eval, and its baseline run is the current setup alone, run twice over the same tasks. That run also feeds the pricing of the plan, since the baseline is then priced from its measured cost per request. It feeds the eval check as well, the check of the eval itself that comes before every search.